**`max_tokens` stops in an advisor tool agent loop**

`max_tokens` can cut a Messages API response off in an agent loop that uses the advisor tool, the beta Claude Platform feature where an executor model consults a stronger advisor model. When it does, remove the truncated assistant turn from `messages` and retry with a higher `max_tokens`. A second option exists if the truncated turn contains no `tool_use` block: keep the turn and continue the response by adding a new user message.